An operations lead depends on a few plugins for her weekly reporting in Cowork. Since IT rolled out new developer settings to every laptop, her local tasks in Claude Desktop start without any of them.

A setting that produces this is `disableSideloadFlags`, one of Claude Code's managed settings. When it is set, Claude Desktop passes no plugins to Cowork tasks. A Claude Code key has this reach because Cowork (local mode) runs Claude Code on the member's computer.

She should ask IT to check her laptop's `managed-settings.json` file and any Claude Code policy from the device management tool for `disableSideloadFlags`, then decide whether Cowork users should go without plugins. Claude Code's managed settings, apart from `cleanupPeriodDays`, stop applying to Cowork when the Claude Desktop policy sets `requireCoworkFullVmSandbox` to `true`.